**Q: Getting 404 on some Artifact content downloads and 503 on others. What does each mean, and how do I handle the 503?**

On the Compliance API's Download Code Artifact Content endpoint, `GET /v1/compliance/apps/code/artifacts/{artifact_id}/content`, a `404` has two possible causes: the Artifact doesn't exist, or the API key cannot read it. A `404` alone therefore doesn't prove that the Artifact is gone, and both the ID and the key's access are worth checking.

A `503` means that the content can't be produced right now. If the response has a `Retry-After` header, wait that number of seconds before trying again. When the header is absent, retry with backoff.